**Which Claude Code CLI options don't work together with `--environment`?**

Two groups. First, `--output-format stream-json` isn't supported when you dispatch a session to a self-hosted environment; use `--output-format json` if a script needs to parse the result. Second, you can't add flags that resume, attach to, or preconfigure a session. Examples are `--resume`, `--continue`, `--teleport`, `--session-id`, and `--init-only`.

`--environment` creates a new session, prints its ID and link, and exits. To add a message to that session later, make a separate call:

```bash
claude -p "<message>" --cloud <session_id> --output-format json
```

The `--environment` flag requires Claude Code v2.1.224 or later, and self-hosted environments are in public beta on Team and Enterprise plans.